# How to Write a `fallbacks` Entry for a Claude API Beta Request

In the Claude API's beta Messages API, `fallbacks` on a `/v1/messages` request lists substitute models for the server to try when the requested model declines for policy reasons. Each item is a `BetaFallbackParam`. These steps build one.

1. **Set `model`.** It is the only required key.
2. **Use only the permitted overrides.** They are `max_tokens`, `thinking`, `output_config` and `speed`. Each applies to that attempt alone and is validated as if the request had been made to the entry's `model`. Any other key is rejected at parse time.
3. **Decide on `max_tokens`.** A number here replaces the request's value for the attempt. Omitting the field or setting it to `null` keeps the request's `max_tokens`.
4. **Add `output_config` if the attempt needs different output parameters.** The field takes a `BetaOutputConfig` or null, and it is combined with the request's `output_config` one field at a time.
5. **Choose an inference speed.** The `speed` field accepts `"standard"`, `"fast"` or null. Under the `server-side-fallback-2026-07-01` beta header, an entry without `speed` runs at `fast` only when the request sets `speed` to `fast` and your organization can use fast mode on the entry's `model`. In the remaining cases, and when the field is `null`, the attempt runs at `standard`.

This fragment uses a placeholder for the model name:

```json
{
  "fallbacks": [
    {
      "model": "<substitute-model>",
      "max_tokens": 2048,
      "speed": "standard"
    }
  ]
}
```

The attempt on that model gets a `max_tokens` of 2048, and the value holds for that attempt only.